A ticket lands in Aisha's help desk queue at a university lab, with a screenshot of a policy notice that reads like the one for remote servers. The researcher insists he never connected to another machine, and Aisha starts hunting for a forgotten server login.

No server is involved. For a Code session in WSL (Windows Subsystem for Linux), Claude Desktop reuses the message it shows for policy status on a remote host, meaning a session over SSH. The difference is that `wsl:<distribution>` appears in place of the host. The message shows when Claude Code answers that it doesn't apply the organization's Claude Desktop policy values and a limit from the policy is missing. This WSL check needs Claude Desktop 18.19841.0 or later. Aisha should read the name after `wsl:` to learn which distribution is affected, then look at the Claude Code managed settings that distribution uses.